Two requirements, adaptive thinking and 200,000 tokens or more of context window, can be turned into a shortlist of Claude models with a few lines of Python. The first maps to `capabilities.thinking.types.adaptive.supported` and the second to `max_input_tokens`, with `or 0` supplying a number if the value is empty. Both conditions are applied to the Models API results from the Anthropic SDK's `client.models.list()`:

```python
shortlist = [m for m in client.models.list()
             if m.capabilities and m.capabilities.thinking.types.adaptive.supported
             and (m.max_input_tokens or 0) >= 200_000]
```